**What does Skill scanning in claude.ai and Cowork look for, and when does it run?**

*We just enabled Plugin security scanning on our Claude Enterprise org. What triggers a scan, and what is it checking?*

From the moment the setting is on, scanning applies to custom Skills that members upload or edit in claude.ai or Claude Cowork. It covers uploads and edits made after you enabled it.

Every scan looks for signs of malicious behavior, which include:
- code execution that is hidden
- your data being transferred to an outside service
- instructions that tamper with Claude's safeguards

The outcome determines whether members can use the Skill. Keep running the manual review checklist alongside it, since scanning is a complement to that review.